**Q: I've tuned Couchbase for years and still call the queries N1QL. My impression is that the Couchbase plugin for Claude only writes new queries and has nothing for slow ones. True?**

That impression is mistaken. The Couchbase plugin includes a skill named `couchbase-query-optimizer`, which its Claude marketplace listing says diagnoses and tunes slow Couchbase SQL++ / N1QL queries, so both names appear in its scope. The skill's description lists the questions that it is meant for, among them query performance, slow queries, EXPLAIN plans, why an index isn't being used, IntersectScan and PrimaryScan. Writing a new read-only query from a plain-English question is the job of a separate skill in the same plugin, `couchbase-natural-language-querying`.